**Our tunnel's page in claude.ai says "Beta token." Does that matter before I deploy with Helm?**

It does. That label marks the tunnel as a research preview MCP tunnel, and research preview tunnels have their own upgrade guidance, titled "Upgrading from research preview." Read it before you begin the Claude Enterprise setup on Kubernetes.

Three signs on a tunnel's page in claude.ai identify a research preview tunnel, and any one of them is enough:

- The page carries a **Beta** badge.
- The page shows **Beta token**.
- The **Connect tokens** section is missing.

The last sign is easy to overlook. In the current setup, an Owner creates the tunnel client's token under **Connect tokens**, so a tunnel page without that section is a research preview tunnel.